Bills, new leads, scheduling requests and customer complaints reach a small business as email before they show up anywhere else. That observation is why Anthropic's Small Business plugin, in the anthropics/knowledge-work-plugins repository on GitHub, treats its email triage skill as the starting point for its other skills. The skill in question is inbox-manager, whose handoffs reference describes it as the plugin's trigger surface, since most business events are first seen in the inbox.